An upcoming change to a pottery studio's class-booking bot will force Terraform to swap one Claude resource for a fresh copy. That resource has a safeguard against deletion switched on, and the developer is working out how many applies to schedule.

The answer is three. In the Anthropic Terraform provider, the safeguard is the `deletion_protection` argument, and switching it off has to be applied by itself before the resource is destroyed or replaced:

```hcl
deletion_protection = false
```

The first apply contains only that edit. The second makes the change that replaces the resource. The third restores protection on the replacement:

```hcl
deletion_protection = true
```

Had the goal been to destroy the resource outright, two applies would do: one that turns protection off, and a later one that destroys it.